`/add-commerce-flow`, a command of the commerce-builder Claude Code plugin in anthropics/commerce-agents, closes with two actions. It tells Claude to update the decision record, the `## Commerce agent decision record` section of the project's `CLAUDE.md`, noting the flow indexed and the methods wired. It then has Claude suggest `/author-commerce-evals`, the command that builds the eval suite.